A customer-managed key, also called CMEK, is an encryption key that lives in your own key management service and encrypts your data on Claude Platform. Attaching one to a workspace that already serves traffic can take up to a day to take effect, so leave that much time before relying on it. The alternative is the Anthropic-managed key, which Anthropic uses to encrypt your data whenever you haven't attached a key of your own.